**Windows users get `AADSTS50011` every time they sign in to the local Microsoft 365 connector in Claude Desktop on 3P. Shouldn't `auto` switch them to the browser?**

Not in this case. On Windows, a missing broker redirect URI does not trigger the browser fallback. The OS identity broker shows Entra error `AADSTS50011` in its own sign-in dialog, and closing that dialog counts as canceling, which never causes a fallback. Every attempt ends at the same error until you register the broker redirect URI on the Microsoft Entra app for local mode.

Setting `microsoftAuthBroker` to `disabled` makes sign-in use the browser instead. However, device-based Conditional Access policies block those tokens unless the browser provides the device identity.